**I played a lot of Minecraft years ago, and y=11 was always the level for diamonds. I'm setting up an agent for Anthropic's Agent Battle workshop now, so I should aim it at y=11, right?**

No. The `mining` skill that ships with Agent Battle, the Claude Managed Agents workshop demo in the anthropics/cwc-workshops repository, calls the y=11 advice obsolete because it dates from before Minecraft 1.18. According to that skill, diamond ore generation peaks at about y = -58 in Minecraft 1.18 and later. The skill's own description refers to Minecraft 1.20, which falls in that later range, so the depth to aim for is around y = -58.